**After editing a secret manager policy**

A changed policy can alter what a self-hosted Claude Managed Agents server is allowed to do in its secret manager, so test the setup again after every such change, as you did ahead of the first start. The test takes a throwaway secret through creation, reading and deletion under the server's prefix, with no server start involved. Expect exit code `0` and a final line saying `pass`. Azure Key Vault users should run it against their key vault before depending on it. The command is `cma-server validate-store`.